**Q: Our databases and registries are only reachable on the internal network. Could a Claude Code session get to them without us opening them up to the outside?**

With self-hosted environments, it can. This Claude Code feature, in public beta as of Anthropic's August 6, 2026 announcement, runs sessions on the organization's own infrastructure. Anthropic calls this benefit network access: because sessions run inside the organization's network, they can reach internal services, databases and registries without exposing them to the public internet. Network access was one of the key reasons Anthropic saw organizations in its preview program adopt self-hosted environments, alongside customizability and compliance.